**I launched a Claude Managed Agents session yesterday and forgot to set a spending cap. Can I update it to add one now?**

You can't. In Claude Managed Agents (beta), creation is the only moment when a budget can be attached to a session, so one that started without a `budget` object has no way to gain one afterward. A session that was created with a budget is different: you can change that budget later, or remove it. For future sessions that may need a cap, include it in the create call, as in this Python SDK example with existing `agent` and `environment` resources:

```python
session = client.beta.sessions.create(
    agent=agent.id,
    environment_id=environment.id,
    budget={
        "type": "limit",
        "max_list_cost": {"amount": "500", "currency": "USD"},
    },
)
```

The amount is in US cents, so this cap is $5.